**Can I stream the grader's reasoning in Claude Managed Agents?**

I keep seeing an "ongoing" event during evaluation and assumed it held partial thoughts I could display in my UI. Which field has them?

**Answer:** None of them. In Claude Managed Agents (beta), `span.outcome_evaluation_ongoing` is a heartbeat sent while the grader, the evaluator that scores the agent's work against your outcome's rubric, is running. Its internal reasoning is opaque, and the event tells you only that grading is underway:

```json
{
  "type": "span.outcome_evaluation_ongoing",
  "id": "sevt_01ghi...",
  "outcome_id": "outc_01a...",
  "iteration": 0,
  "processed_at": "2026-03-25T14:02:10Z"
}
```

It suits a "still grading" indicator. For written feedback, wait for `span.outcome_evaluation_end` and read its `explanation` field.